Viktor, a front-end developer, wrote instructions telling Claude to run a small Python color checker, and he typed the full path to the script under his own home directory. He now plans to share the folder with teammates, whose copies will sit somewhere else.

The folder is a custom skill: a `SKILL.md` file of instructions plus an optional `scripts/` folder of code that Claude runs while following the skill. Scripts should be referenced from `SKILL.md` with `${CLAUDE_SKILL_DIR}`, so that the path resolves wherever the skill is installed. Viktor replaces his personal path with that variable and keeps the part of the path inside the skill folder:

```markdown
Before you finish, run `python3 ${CLAUDE_SKILL_DIR}/scripts/check_contrast.py` on any color pairs you chose.
```

The same line then finds `check_contrast.py` in each teammate's installed copy of the skill.